**Am I right that Airtree trains everyone who uses Claude Cowork, not only the technical staff?**

That is correct. Airtree Partner Jackie Vullinghs said that all users complete training on responsible AI use. Support continues after that training: Airtree's IT and Security Manager provides ongoing guidance so that the venture capital firm meets its obligations to protect sensitive data. Vullinghs listed the training and guidance among the measures that let Claude Cowork fit Airtree's handling of sensitive information, together with an initial assessment before use, a record of usage and human review of generated content.